After a first image request to Claude works, the next question is often technique: how to approach a chart that needs interpreting, or a form whose content has to be extracted. Anthropic collects tips and best practices for vision tasks like these at https://platform.claude.com/cookbook/multimodal-getting-started-with-vision, which is the multimodal recipe in the Claude cookbook.